A core-facility bioinformatician has placed a collaborator's samples onto an existing single-cell atlas, and the new cells fit the atlas badly. She used scArches, a transfer-learning approach that maps new data (the query) to a pre-trained reference model without full retraining. In the scvi-tools skill of Anthropic's bio-research plugin, the scArches reference says poor mapping is caused by the query being too different from the reference, and it suggests considering retraining with the combined reference and query data. It shows the retraining this way:

```python
adata_ref.obs["dataset"] = "reference"
adata_query.obs["dataset"] = "query"
adata_combined = sc.concat([adata_ref, adata_query])
adata_combined.layers["counts"] = adata_combined.X.copy()

scvi.model.SCVI.setup_anndata(
    adata_combined,
    layer="counts",
    batch_key="dataset"
)
new_model = scvi.model.SCVI(adata_combined, n_latent=30)
new_model.train(max_epochs=200)
```

There is a trade-off: the reference notes that retraining on combined data doesn't preserve the reference exactly, though it may give better results.